Fatima chairs a group in the Model Context Protocol (MCP) project but is not a Maintainer. Her group has agreed on a change, a pull request is ready, and participants are asking her to declare the spec text approved and merge it.

She cannot do either herself. SEP-2148, MCP Contributor Ladder (created 2026-01-15, status Final, kept as a historical record), gives Working Group Leads and Interest Group Facilitators authority over group operations but not spec approval. Those who lack Maintainer status work with Maintainers for merge decisions. Fatima runs the group, brings the pull request to a Maintainer for the merge decision, and leaves spec approval outside her own role; spec changes are among the matters that require Core Maintainers. If she later wants to become a Maintainer, her time as a Lead or Facilitator is treated as valuable experience for that advancement.